**Worked example: cleaning up after a disbanded team with the Anthropic Go SDK**

A team has been dissolved, and an administrator scripts the cleanup in Go with the Anthropic SDK (anthropic-sdk-go). The script holds three strings: an RBAC (role-based access control) group ID, a ClaudeTag Slack channel ID and a ClaudeTag bundle ID. Every service involved is beta and sits under `client.Beta.Organization`.

The group's Claude Code managed settings come first. `RBACGroups` handles these per group, and `Delete` is one of its four methods, alongside `Get`, `List` and `Set`.

```go
var groupBody anthropic.BetaOrganizationClaudeCodeManagedSettingRBACGroupDeleteParams
deletedSettings, err := client.Beta.Organization.ClaudeCode.ManagedSettings.RBACGroups.Delete(ctx, rbacGroupID, groupBody)
if err != nil {
	return err
}
```

The request is DELETE /v1/organizations/claude_code/managed_settings/rbac_groups/{rbac_group_id}, and `deletedSettings` has the type `*anthropic.BetaDeletedClaudeCodeRBACGroupManagedSettings`.

Next is the Slack channel entry.

```go
var channelBody anthropic.BetaOrganizationClaudeTagSlackChannelDeleteParams
deletedChannel, err := client.Beta.Organization.ClaudeTag.SlackChannels.Delete(ctx, id, channelBody)
if err != nil {
	return err
}
```

This one sends DELETE /v1/organizations/claude_tag/slack_channels/{id} and returns `*anthropic.BetaClaudeTagDeletedSlackChannel`. The two return types place the word `Deleted` differently. It follows `Beta` directly in the RBAC group type, and it follows `BetaClaudeTag` in the Slack channel type.

For the bundle, the script has no matching step. `client.Beta.Organization.ClaudeTag.Bundles` has `New`, `Get`, `Update` and `List`, but no `Delete` method, so the script leaves the bundle ID out of its deletion calls.